The material-contract-schedule skill, part of Anthropic's claude-for-legal corporate-legal plugin, lists ten common categories of prong, the conditions in a purchase agreement's Material Contract definition. They are dollar-value threshold (annual or aggregate), term length, change-of-control or anti-assignment provision, exclusivity or non-compete, top N customer or supplier contracts, real property leases, IP licenses (in-bound and out-bound), related-party agreements, government contracts, and contracts outside the ordinary course. The skill warns that these categories are not a substitute for reading the purchase agreement, and that the list the agreement uses controls.